**Questions from an MCP gateway operator about SEP-2567**

*Our gateway routes Model Context Protocol (MCP) traffic by session ID. What changed?*
SEP-2567, "Sessionless MCP via Explicit State Handles" (created 2026-03-11, status Final), removes sessions from the protocol entirely. It does not retain them as an opt-in capability, even though SEP-2575 had already made MCP workable behind load balancers and without sticky routing by removing the `initialize` handshake.

*Is that a breaking change?*
Yes, and the proposal says so. It cites an automated survey of a random sample of 1000 open source MCP server repositories, classified by per-repo LLM analysis. Of those, 90.0% never referred to the session ID at the application level and needed no migration.

*Where do gateways fall in that survey?*
Proxy or gateway sticky routing accounted for 0.7%. The group is small but includes the hardest-hit case, the gateway that spawns one upstream per session. Plan for a designed replacement, because a mechanical edit does not cover it.

*Without a session end, what tells us to free resources?*
SEP-2567 answers that the session end was never a trustworthy trigger. Some clients scope a session to an app launch and never end it, some end it after every tool call, and some end it on a page reload or network blip that has nothing to do with the conversation. A stateless HTTP server behind a load balancer never sees a connection close.

*Didn't the session ID at least let users resume?*
Rarely. Resuming required the client to persist `Mcp-Session-Id` out of band and send it again, and almost no clients did. Explicit handles, the IDs such as `basket_id` that tools return to the model, travel in the chat transcript, so resumption through them behaves consistently across clients.